Task 2 of the initiating-coverage skill in Anthropic's financial-services repository is Financial Modeling. It extracts historical financials and builds an Excel model with projections and scenarios, following the instructions in `references/task2-financial-modeling.md`. Access to company financial data is required. For a public company this means the latest 10-K annual report from SEC EDGAR, and for a private company it means financial statements or available estimates. The user may instead supply pre-extracted historical financials. Company research from Task 1 is optional and serves as business context.